An IT administrator on Windows sends a running sandboxed tool one update that adds a website and also changes which folders it may touch. The website becomes reachable, the folder access stays as it was, and no message appears.

This matches how Anthropic's Sandbox Runtime (srt) handles `--control-fd`, its channel for live config lines, on Windows. srt looks at the line's file-access set, meaning `filesystem.*` together with `credentials.files`, and notices when it differs from the set applied at startup. It says so only under `SRT_DEBUG`, which explains the silence.

The set applied at startup stays in force because the ACL grant is session-wide. The rest of the line is still applied, so a change to `network.allowedDomains` takes effect on the next connection. To see the notice, she runs under `SRT_DEBUG`. To get different file access, she has to start srt with those rules in place.